For information about a company in S&P Global data, one Claude marketplace plugin has tools named for each topic. Summaries and descriptions correspond to `get_company_summary_from_identifiers` and `get_company_description_from_identifiers`, and other names to `get_company_other_names_from_identifiers`. Competitors and business relationships have `get_competitors_from_identifiers` and `get_business_relationship_from_identifiers`, and there is also `get_info_from_identifiers`. The plugin offering them is S&P - Deterministic Retrieval.